With all bids in, a commodity buyer wonders why the chat reply is so short and where the side-by-side view went. The bid comparison is the one report that the supplier-quote-request skill in Claude for Manufacturing saves as a page instead of printing. It is written to `sourcing-output/bid-comparison.html`.

The page has a set order: the recommendation and next-step question first, then the table with its Readiness column, then the drafts expanded, then the detail. The reply itself is a short summary plus every draft in full, so the buyer still reads each draft in the conversation. When there is no way to write a file, the skill prints the whole comparison in the reply. The comparison is internal, like the bid records and the recommendation.